Every pull request at a campsite-booking company carries a checkbox: "I confirmed that my key is for the production workspace." People tick it without looking, and the team wants a check that a machine performs.

On the Claude API, the Anthropic Terraform provider has an optional workspace pin for this:

```hcl
provider "anthropic" {
  organization_id = "00000000-0000-0000-0000-000000000000"
  workspace_id    = "wrkspc_00000000000000000000000"
}
```

The ID is listed under Workspaces in the Claude Console. The credential determines which workspace the provider acts in, and `workspace_id` only checks it. With a key scoped to a different workspace, the provider stops with an error.

One exception exists. A personal or service account key scoped to the organization acts in the workspace that `workspace_id` names, and the provider errors if the key can't use it. Blocks that use an Admin API key, or a token whose only scope is `org:admin`, can't set `workspace_id`.